**One principle and four rule areas for minimal code from Claude**

Keeping Claude Opus 4.5 or Claude Opus 4.6 to simple, focused changes takes a principle plus specifics. The principle is that a change belongs only if it was directly requested or is clearly necessary. The specifics cover four areas: how far the work reaches (scope), comments and annotations (documentation), error handling and validation (defensive coding), and helpers or future-proofing (abstractions). Anthropic packages both parts in its sample prompt to minimize overengineering, whose first words are "Avoid over-engineering."